A front-end developer at a tutoring company needs a React panel that shows a tutor's screen when it appears, empties when it ends, and leaves no listeners behind. The `ScreenShare` component in the partner-built Zoom plugin's screen-share guide for the Zoom Video SDK for Web shows the pattern.

Inside `useEffect`, it registers handlers for two events and removes both in the cleanup function:

```typescript
client.on('active-share-change', handleShareChange);
client.on('passively-stop-share', handlePassiveStop);

return () => {
  client.off('active-share-change', handleShareChange);
  client.off('passively-stop-share', handlePassiveStop);
};
```

When `handleShareChange` receives state `'Active'`, it attaches the view and appends it to a ref container:

```typescript
const element = await stream.attachShareView(payload.userId);
containerRef.current.innerHTML = '';
containerRef.current.appendChild(element);
```

For any other state, it calls `stream.detachShareView(activeShareUserId)` with the stored sharer ID and clears the container. `handlePassiveStop` sets `isSharing` to false.